**Are the location ranges in Claude citations inclusive or exclusive?**

*Off-by-one check: do citation ranges include the end value, and does everything start at 0?*

Ends are always exclusive in Claude API citations, but the starting number depends on the document type:

| Document type | Location unit | Counts from | End |
| --- | --- | --- | --- |
| Plain text | Character | 0 | Exclusive |
| PDF | Page | 1 | Exclusive |
| Custom content | Content block | 0 | Exclusive |

Block indices refer to positions in the `content` list that you supplied in the custom content document. For plain text, a range from 0 to 20 covers characters 0 through 19. For a PDF, a range that starts at page 1 and ends at page 2 covers page 1 alone.